**`anthropic_api_key` and `claude_code_oauth_token`**

`anthropic_api_key` is the input of the Claude Code Base Action (`anthropics/claude-code-base-action@beta`) that carries an Anthropic API key for direct Anthropic API authentication. Its counterpart, `claude_code_oauth_token`, carries a Claude Code OAuth token and serves as an alternative to the API key. Both inputs are optional and default to `''`. The action's examples read either credential from GitHub secrets, as this step does with the API key:

```yaml
- name: Run Claude Code with direct prompt
  uses: anthropics/claude-code-base-action@beta
  with:
    prompt: "Your prompt here"
    claude_args: '--allowedTools "Bash(git:*),Read,Glob,Grep"'
    anthropic_api_key: ${{ secrets.ANTHROPIC_API_KEY }}
```